**What a PostModelSwitch hook reads and what it can say**

Claude Code hooks are handlers that run automatically at set points in a session. The `PostModelSwitch` event, available from Claude Code v2.1.251, fires after the session's model has changed, so it cannot block anything. Its purpose is to give Claude guidance that applies to particular models.

The input has the same fields as a `PreModelSwitch` hook, the event that runs before a requested switch. Among them are `from_model`, `to_model`, `requested_model`, `source` and `context_tokens`. The `hook_event_name` is `"PostModelSwitch"`. A shortened input for `/model opus` in a session running Sonnet 5 looks like this:

```json
{
  "hook_event_name": "PostModelSwitch",
  "from_model": "claude-sonnet-5",
  "to_model": "claude-opus-5",
  "requested_model": "opus",
  "source": "command",
  "context_tokens": 182340
}
```

`source` says where the change came from. `PostModelSwitch` shares `"command"`, `"picker"` and `"sdk"` with `PreModelSwitch` and adds two values:

- `"auto"` marks an automatic fallback or another change that Claude Code made on its own. In this case `requested_model` is `null`.
- `"resume"` marks the model restored when a session is resumed. Here `requested_model` holds the saved model setting that Claude Code restored.

A hook has two ways to pass text to Claude. It can print plain text to stdout and exit 0, or it can return JSON output containing an `additionalContext` string. Either way, the text travels with the next request after the switch.

Several switches can happen before that request is sent. Claude Code then delivers only the output for the target model of the last switch, and Claude does not see the output for the intermediate models.